An unstable step in a Zoom SDK upgrade has to halt progress to the next one. Every hop, or version jump, is checked at minimum for SDK initialization and auth, the join/start/session entry flow, and cleanup, leave and disconnect behavior. Core audio, video and share flows are tested if applicable, along with the critical product-specific features the customer uses. This is the per-hop validation step of the SDK Upgrade Workflow in the partner-built Zoom plugin for Claude.